Every few minutes, a scheduled job on Arjun's server runs `claude -p` to triage incoming reports. A plugin's tool server failed once, and later runs print `Skipping connection (recent failure cached; ...)` and work without its tools. He has fixed the cause and wants the next run to try again.

Claude Code skips a plugin's stdio MCP server when a connection to it failed less than 15 minutes earlier. To clear that for `claude -p`, Arjun starts an interactive Claude Code session that matches the job in these ways:

- it loads the same plugin
- it runs on the same machine
- it uses the same operating system account
- it has the same `CLAUDE_CONFIG_DIR` value

In that session he reconnects the server from `/mcp`. Once the server connects, Claude Code tries the connection in his next `claude -p` run.